When a deal team needs the same data points pulled from every document in a folder, the useful output is a table with a row per document, a column per data point, and a verbatim quote backing each cell. Anthropic's `diligence-grid` template produces that table by running the `tabular-review` skill headless over a fleet of extractor workers, guided by a column schema. This is the template's grid mode, which its README in anthropics/claude-for-legal describes as the workhorse of M&A diligence.